**Q: We required Bash sandboxing in Claude Code's managed settings and locked the allowed hosts list. I've been telling our security team that everything is contained now. Is that fair to say?**

That overstates it. Bash sandboxing in Claude Code isn't a security boundary. The locked list governs which hosts sandboxed shell commands connect to, but hooks, local MCP servers, and mods run outside the sandbox entirely. By default, developers can also exclude commands from it. Other managed settings cover some of this: `allowManagedHooksOnly` restricts hooks and mods that developers and their plugins add, and managed MCP configuration decides which MCP servers load. Anything else that runs on a developer's computer has to be limited with your organization's device management and firewall tools.